**An old key from a previous employer or project**

A leftover key in `ANTHROPIC_API_KEY`, perhaps from a former job or project, can belong to an organization that is now disabled, and the API rejects Claude Code requests that use it. The message then opens with `Your ANTHROPIC_API_KEY belongs to a disabled organization`. An opening of `API Error: 400` points elsewhere, to credentials like your saved login or an `apiKeyHelper` key. Both are forms of the "This organization has been disabled" error.